**Q: My instinct is to clean up error messages and use the correct technical terms so our help articles look professional. Is that what Claude does when it drafts with /kb-article?**

No, the instructions point the other way. The `/kb-article` skill, part of the customer-support plugin in Anthropic's knowledge-work-plugins repository, drafts knowledge base articles and tells Claude to optimize them for keyword search. One rule is to include exact error messages, because customers copy-paste error text into search. A second rule is to use customer language rather than internal terminology. The skill's example is to write "can't log in" instead of "authentication failure". Under that guidance, an article about login trouble quotes the error text exactly as it appears and describes the problem in the words a customer would use.